# Saying no to an address: raise, don't return

A tourist office's trip-planning agent should open only local attraction sites. The developer wrote a checker that returns `True` or `False` and wonders how to hook it up.

The browser toolset class, in beta in the Python and TypeScript SDKs, takes a URL policy: a function that the SDK runs on `navigate` URLs. The policy returns nothing and refuses a URL by raising `ToolError`, so the boolean checker goes inside it:

```python
from anthropic.tools import ToolError
from anthropic.tools.browser import BetaURLContext

def url_policy(context: BetaURLContext, url: str) -> None:
    if not is_allowed(url):
        raise ToolError(f"blocked: {url} is not on an allowed host")
```

Pass it to your driver class as `MyBrowser(backend, url_policy=url_policy)`, where `backend` is your automation wrapper. TypeScript imports `ToolError` from `@anthropic-ai/sdk/helpers/beta/toolsets`.

Without a policy, the SDK checks no URL. Even with one, a clicked link or a redirect can reach loopback, link-local, and private network addresses.